**Planning the plumbing for bulk energy audits**

A home-energy company wants Claude to produce audits while a slow heat-loss model runs in the background. The design sketch has two conveniences: submit thousands of homes as one overnight job, and let the SDK handle the back-and-forth with tools.

Async tools on the Claude Messages API support neither. Batch processing is not available with them: in a batch, a request that has the wait tool or `status` ends with an `errored` result. The SDK tool runner is not available either. The company has to build its own async tool loop that calls the Messages API directly, sending each home's conversation as ordinary requests and delivering the heat-loss model's results itself. Any audits that do go through a batch must contain neither the wait tool nor `status`.